**Choosing between a 400 error and dropped thinking blocks**

When an edit to the system prompt, tools or earlier messages invalidates a thinking block in a Claude Fable 5.1 conversation, the block has failed the Claude API's prefix check. A developer can pick the consequence. To have the whole request refused with a 400 error, choose the value `"error"`. To have the API discard the blocks that are no longer valid, choose `"drop_block"`. Either value goes in `thinking.block_binding.prefix_mismatch_behavior`, a beta setting that works only when the request carries the `thinking-binding-controls-2026-08-01` beta header.